**Which status code should my test expect for a made-up Claude API beta name?**

*Writing an integration test for our HTTP client. Sending junk in `anthropic-beta` on purpose. 404? 422?*

Assert on `400`. The `anthropic-beta` header turns on experimental Claude API features, and when it carries a name that isn't a valid beta, the API responds with HTTP `400` and an error whose type is `invalid_request_error`. A request like this triggers it:

```http
POST /v1/messages
Authorization: Bearer YOUR_API_KEY
anthropic-version: 2026-10-21
anthropic-beta: invalid-beta-name
content-type: application/json
```

In the response body, check that `error.type` equals `invalid_request_error`. Keep in mind that a real beta your organization lacks access to produces the same `400`, so this status and type alone don't prove the name was misspelled.